# Runbook: turning off batch processing for one role on Claude Platform on AWS

**When to use it.** A role should keep sending real-time requests to Claude Platform on AWS (the Claude API run by Anthropic and accessed with AWS credentials) but should stop creating or reading batches.

**Where the change goes.** AWS IAM controls access to the platform. A standard IAM policy on the principal allows or denies API actions on workspaces, and the resource `arn:aws:aws-external-anthropic:*:*:workspace/*` is the wildcard form that matches workspaces.

**Step 1. Add the Deny statement.**

```json
{
  "Effect": "Deny",
  "Action": [
    "aws-external-anthropic:CreateBatchInference",
    "aws-external-anthropic:GetBatchInference",
    "aws-external-anthropic:ListBatchInferences"
  ],
  "Resource": "*"
}
```

**Step 2. Warn anyone who still reads batch output with this role.** `GetBatchInference` authorizes two routes: the one for batch metadata and the one for batch results. Once it is denied, the role can neither look up a batch's metadata nor fetch its results.

**Step 3. Send a real-time request as the role.** It should succeed if the role's Allow statements are unchanged.

**If step 3 returns a 403 `permission_error`.** Read the action named in the message. When it is `sts:GetWebIdentityToken` or `sts:TagGetWebIdentityToken`, the batch Deny is not the cause: the role lacks that AWS STS permission, perhaps because it was dropped during the edit. Every caller needs both STS actions, whether it signs with SigV4 or presents an API key, and granting `aws-external-anthropic` actions does not substitute for them. Restore the missing action and repeat step 3.